**Rollout checklist for memory stores on TypeScript self-hosted workers**

Work through these items before attaching memory stores to Claude Managed Agents (beta) sessions that run on your own infrastructure. The component in charge is `EnvironmentWorker`, which executes tool calls and keeps local store directories in sync with Anthropic's copy.

1. **Make `/mnt/memory` writable in the per-session image.** Skip the host bind mount if you like: the worker uploads before the sandbox exits, and a discarded sandbox leaves no directories to remove.

2. **Pass an abort signal to the per-session worker.** The entrypoint is `new EnvironmentWorker({ client, workdir: "/workspace", signal: controller.signal }).handleItem()`, where `controller` is an `AbortController`. Register `process.once` handlers for `"SIGTERM"` and `"SIGINT"` that call `controller.abort()`.

3. **Check how your orchestrator stops containers.** An early stop has to be a signal that the entrypoint converts into cancellation. A kill prevents the upload.

4. **Put sync settings in the options object.** There are two, sync interval and delete propagation. Python services set the same pair in the constructor or through `client.beta.environments.work.worker()`, and Go services in `environments.EnvironmentWorkerOptions`.

5. **Consider starting with logged deletes.** This worker syncs every 10 s and records what it would delete from the store without deleting it:

```typescript
new EnvironmentWorker({
  client,
  environmentId,
  environmentKey,
  workdir: "/workspace",
  memorySyncIntervalMs: 10_000,
  memorySyncDeletions: "log_only",
});
```

6. **Mind the units when comparing with other SDKs.** TypeScript's `10_000` is milliseconds. The matching Python call takes seconds:

```python
EnvironmentWorker(client, environment_id=..., environment_key=..., workdir="/workspace",
                  memory_sync_interval=10, memory_sync_deletions="log_only")
```